On a front-end team, Ingrid maintains the permission settings for Claude Code. She wants Claude to run the project's npm scripts without asking, and a colleague wants the same for directory listings in PowerShell. Looking at the tool list, she sees Bash, Monitor and PowerShell and expects to write three rules.

Two are enough, because several Claude Code tools share a rule format. Both of these are command-pattern rules, meaning the text in parentheses is matched against the command:

```text
Bash(npm run *)
PowerShell(Get-ChildItem *)
```

The first applies to both the Bash tool and the Monitor tool, so Ingrid needs no separate entry for Monitor. The second applies to the PowerShell tool, which has a rule name of its own. She adds them to `permissions.allow` in settings or through the `/permissions` interface.